**Headline numbers from IG Group's use of Claude?**

Anthropic's case study on IG Group, an online trading and financial services company, lists five results from its use of Claude. Productivity rose by 100% in certain cases. Analysts saved 70 hours each week through AI-assisted analytics and query handling. The payback period on IG Group's AI investment came in at less than 3 months. Speed-to-market improved by triple digits. Outsourcing costs fell significantly. The 100% productivity figure applies only to certain cases, so it should not be read as a company-wide average.